An accountant at a trading firm finds that the clearing account used for token swaps carries a leftover balance when it should be empty. The TRES Finance plugin for Claude Code has a skill for this case, `tres-asc845-swap-reprice-skill`. It reprices the inflow legs of swaps under ASC 845 (Nonmonetary Transactions) so that a swaps/trade clearing account nets to zero.

The skill works in three steps. It first queries subtransactions via MCP. It then runs bundled Python scripts that produce a preview and plan the mutations, meaning the changes to be written. Finally it applies `setManualFiatValue`, but only after the user confirms. The accountant therefore has a preview and must give confirmation before the new fiat values are applied.